`urn:ietf:params:oauth:client-assertion-type:jwt-bearer` is the assertion type that the Sign in with Claude examples (Claude Platform, beta) put in `client_assertion_type`. It accompanies `client_assertion`, the field holding the client assertion, a short-lived JWT from the developer's identity provider. In Python the value is kept as a constant:

```python
JWT_BEARER = "urn:ietf:params:oauth:client-assertion-type:jwt-bearer"
```

Apps with a client secret replace both fields with `client_secret`. Public clients have no assertion and send neither.